**How to assemble and trim the ELA teacher plan**

In Anthropic's `k12-lesson-differentiation` skill (repository anthropics/k12-teacher-skills), a differentiated English language arts lesson consists of one teacher-facing plan and three student materials. These steps follow the skill's ELA reference for the teacher plan, the document with `id: teacher_plan`.

1. **Follow the outline.** The reference supplies an outline that fixes both the content and the order of the document's `sections`. Its first headings are:

```markdown
## Learning Objective
## Differentiation Overview
## Tier Design
```

2. **Turn headings into sections.** Every `##` heading becomes one section, and the body beneath it becomes that section's blocks.

3. **Choose block types.** Use `from_shared` blocks for the standard, the misconceptions and the exit ticket. Use `labeled` blocks for the bold fields.

4. **Check the length.** The plan may run to 3 pages at most. In practice that cap is a budget of about 1,200 words rendered.

5. **Look at the Worksheet tasks line if the plan is too long.** This row of the Tier Design table names the tasks printed in each tier's student material. The reference identifies it as the most common overrun, which happens when the line restates what the student material says instead of naming the items. An entry such as "First read (annotation guide), Central-idea organizer, Summary" shows the intended style.

6. **Cut in the right order.** Tighten the tier sections and the overview first. The closers, which are Flexible Grouping, Why this works and Next Steps, should be touched only after that.